**An old settings tweak hides the pull request command**

Months ago, Amara edited her Claude Code settings to trim the list of commands. Now she wants Claude to open a pull request for her open-source library, and the command for it is gone even after updating and restarting.

Two settings can make `/ship`, Claude Code's command for opening pull requests, unavailable: `disableBundledSkills`, and a `ship-local` entry under `skillOverrides`. To learn which settings loaded, Amara runs this at the Claude Code prompt:

```text
/status
```

The `Setting sources` line lists them. This check applies outside the Desktop app. She then opens each of her own settings files and deletes `disableBundledSkills` and any `ship-local` entry under `skillOverrides`. If either one lives in managed settings, she needs to ask her administrator to make the change.